**Precautions for running Claude Code inside a JetBrains IDE**

Most edits in the working directory go through with no prompt when Claude Code is in auto mode or `acceptEdits` mode, and only protected paths are excepted. In a JetBrains IDE that matters, because the IDE can automatically execute some of its configuration files. Knowing which files Claude Code can modify helps, as does giving Claude only prompts you trust. For the edits themselves, consider switching the permission mode to Manual mode.